Keeping the relevant parts of a search result and throwing away the rest, before anything is loaded into context, spares a model from reasoning over full HTML files. Claude Sonnet 4.6 and Opus 4.6 can do this because code is automatically written and run to post-process the results of each query. Anthropic built this behavior into the February 2026 versions of its web search and web fetch tools under the name dynamic filtering.